**Tool search is not web search**

*Is the "tool search tool" some variant of web search? The name confuses me.*

It searches for tools rather than for web content. The tool search tool (`tool_search`) lets Claude work with thousands of tools by discovering them and loading them on demand. It suits an application with a very large tool library. The web search tool, by contrast, looks on the web for information beyond Claude's knowledge cutoff and cites its sources.

What the two share is their category. Both are server tools in the Claude API, which means they run on Anthropic's infrastructure and need no handler code in your application.